If Claude Desktop refuses an edit by Claude's file tools in a Code session, the folder's `mode` may be `ro` in `allowedWorkspaceFolders`. The refusal arrived with v18.19841.1 on 2026-12-01 and covered places where Claude Code managed settings apply: the computer itself, or an SSH host that runs Linux or macOS. An administrator who wants Claude to change files in that folder switches `mode` from `ro` to `rw`.